A startup's agent refreshes its plugins in the background during long conversations. The founder doesn't want such a refresh to throw away the conversation's prompt cache without anyone deciding to.

The TypeScript Agent SDK has an option for this. Passing `{ holdOnCacheImpact: true }` to `reloadPlugins()` holds a reload that would invalidate the conversation's prompt cache instead of applying it. Claude Code runs the same check that the interactive `/reload-plugins` command makes before it warns about the cache cost.

```typescript
// q is the Query object that query() returned
const result = await q.reloadPlugins({ holdOnCacheImpact: true });
console.log(result.held);
```

The option requires Agent SDK v0.3.268 or later. A Claude Code executable older than v2.1.268, such as one set through `pathToClaudeCodeExecutable`, ignores the option and applies the reload.